Knowing how the platform secures Agent Skills in general tells an architect nothing about whether one particular Skill should be approved. Enterprise deployment therefore treats these as two distinct security questions. "Are Skills safe in general?" is answered by platform-level security considerations. "How do I vet this Skill?" is answered case by case, ahead of deployment approval, by evaluating the Skill against a risk tier assessment and working through a review checklist.